A developer at a small language school has just finished a Windows bot that records practice meetings. It writes two files, `output.yuv` and `audio.pcm`, and she wants to know why she can't treat them like ordinary media files.

The zoom-meeting-sdk-windows skill, part of the partner-built Zoom plugin in Anthropic's knowledge-work-plugins repository, gives the reason. Raw YUV video and raw PCM audio captured with the Zoom Meeting SDK for Windows have no headers. Nothing inside the file describes its format, so she has to state the format explicitly whenever she plays the file with ffplay or converts it with ffmpeg. The skill's playback commands show how, with 1280x720 as the example frame size:

```cmd
ffplay -video_size 1280x720 -pixel_format yuv420p -f rawvideo output.yuv
ffplay -f s16le -ar 32000 -ac 1 audio.pcm
```